How does a car-wash chain's backend know that an incoming request about its supply-ordering agent is authentic? The developer was about to parse the JSON by hand and write a signature check from scratch.

The Claude SDKs already cover this for webhooks that wake a Claude Managed Agents self-hosted worker, the process that runs an agent's tools on the customer's own machines. One call, `client.beta.webhooks.unwrap`, verifies the delivery and returns the parsed event. Python passes it the decoded raw body and the request headers:

```python
event = client.beta.webhooks.unwrap(raw.decode(), headers=headers)
```

TypeScript has the same shape:

```typescript
const event = client.beta.webhooks.unwrap(body, {headers});
```

No signing key appears in the Python call, because the Python client reads it from the `ANTHROPIC_WEBHOOK_SIGNING_KEY` environment variable. With that variable set, the handler unwraps the request first and then looks for `session.status_run_started` before draining the work queue.